`--check-integrations` is an argument to the setup command of the privacy-legal plugin in Anthropic's claude-for-legal repository:

```
/privacy-legal:cold-start-interview --check-integrations
```

It re-runs the availability check for document storage, Slack and scheduled-tasks, then updates `## Available integrations` in the plugin's CLAUDE.md practice profile. It does not re-interview the user. The intended moment is after the user connects or disconnects an MCP (Model Context Protocol connector) and wants the plugin to notice without rerunning the full setup.